`userProfileID:` is a parameter of `ClaudeLanguageModel` in Claude for Foundation Models (Swift, beta, for Apple's Foundation Models framework on the OS 27 betas). It attributes requests to a user's profile when an app makes requests on behalf of its users. The ID originates on your backend, which creates one profile per user with the API's user profiles endpoints (`/v1/user_profiles`), stores the profile's ID with the user, and passes it to the app. Below, `auth` is the app's credential and `profileID` is the value received from the backend.

```swift
ClaudeLanguageModel(name: .opus5_5, auth: auth, userProfileID: profileID)
```